**GitLab and GitHub in Claude Tag, side by side**

Claude Tag connects to both code hosts, but the two integrations work differently in four respects.

*Authentication.* GitLab uses a personal access token that belongs to a service account. Agent Proxy, working at the network boundary outside the sandbox, adds that token automatically to every API request sent to the GitLab host. GitHub uses the Claude GitHub App, which is installed separately.

*Self-managed instances.* For a GitLab server that you run yourself, the hostname is entered in the connector form under **Advanced > Allowed websites**. The self-managed path for GitHub is the GitHub Enterprise setup.

*Pointing at a project in a thread.* On GitHub, writing `owner/repo` in the message auto-attaches the repository. On GitLab, Claude needs the full project URL, which it reads through the API. The same request therefore looks different for each host:

```
GitHub: @Claude take a look at acme/billing
GitLab: @Claude take a look at https://gitlab.com/acme/billing
```

*Handing back changes.* With GitHub, the work comes back as draft pull requests whose author is the Claude GitHub App. With GitLab, Claude manages issues and comments on merge requests, again through the API. A team moving between the two hosts should expect a draft pull request from one, and issue updates or merge request comments from the other.